# Troubleshooting: the Claude Science desktop app is no longer accessible

**Symptom.** You can't use the standalone Claude Science desktop app, or you opened Claude and your earlier Claude Science work isn't there.

**Cause.** The desktop app has closed, and Claude Science is now part of Claude. Access ended on December 16, 2026 for most plans and on January 8, 2027 for Enterprise. Saved work doesn't carry over by itself.

**Fix.** Add your saved work to Claude at claude.ai/move-claude-science. The closure does not delete it.

## Where the app stored things

*Conversations and project material.* The app writes conversation history, project files and artifacts, saved memory, most settings, and stored credentials to a local folder on the computer that runs it. Anthropic doesn't host that folder and doesn't sync it.

*Published custom skills.* These follow a different path. A custom skill that a member publishes from the app is sent to Anthropic and stored with that member's claude.ai skills.

## How the local folder is protected

Encryption covers only part of the folder:

| Contents | Protection |
| - | - |
| Sign-in tokens | Encrypted on the computer |
| Credentials that members store for compute and cloud storage | Encrypted on the computer |
| Everything else in the folder | Operating-system permissions |

Because conversation history and project files fall in the last row, apply your organization's full-disk encryption and device management policies to the folder.